**Upgrade all gateways, then issue new values**

Replacing a possibly exposed credential too early can expose its successor. In self-hosted Claude Managed Agents, this applies to deployments that use the egress gateway: as long as one gateway hasn't been upgraded, wait. Once the last one is upgraded, issue replacements for the values that sandbox code could have read. You can spot them by their content, which either contains `%25` or ends in `%2`, among credentials of the `environment_variable` type.